To keep a triage agent's final reply short, a prompt can fix the line count, limit fields to set choices, cap the free text, and forbid trailing output. Anthropic did all four on a 20-issue triage job with Claude Sonnet 5. The prompt said "Finish with exactly one line in this form: DECISION | LABEL | REASON" and listed the allowed values for the first two fields. It held REASON to one clause under 15 words and closed with "Output nothing after that line." This was the one-line instruction, the most compact of three answer formats measured.